# How to kill a session's sandbox on Docker Compose (self-hosted Claude Managed Agents)

This guide is for administrators who run self-hosted Claude Managed Agents with Docker Compose. Your Anthropic account team handles requests for access to the self-hosted product, and members of a Claude Console organization that has it can sign in and switch to that organization.

**First, pause the session's own agent**, which may be a coordinator. If you skip this, a fresh sandbox can make the same tool call again.

**Second, kill the container.** Select it by the `cma-server.session` label, substituting your session's ID:

```bash
docker kill $(docker ps -q \
  --filter label=cma-server.session=sesn_local_011CZkZAtmR3yMPDzynEDxu7)
```

An empty match means that you should recheck the ID and the Docker host. If the session's tools run on your own workers, stop the container or VM that runs them.

**Third, force-stop the work item.** A work item is the session's entry in the queue of its environment, and force-stopping it ends the token that the worker holds for this session. With the Anthropic Python SDK and an administrator's credential, pass the session ID and the environment ID to the method under `client.beta`:

```python
client = Anthropic()

work = client.beta.environments.work.stop(
    "sesn_local_011CZkZAtmR3yMPDzynEDxu7",
    environment_id="env_local_01595EKxaaTTGwwY3kyXdtbs",
    force=True,
)
print(work.state)
```

The printed state should be `stopped`. A `404` error is what you get for a deleted session.

**Fourth, rotate credentials.** Anything that the sandbox could read has to be revoked and replaced. One example is the environment key of a worker that polls for work. Pay attention to the server API key, since code that has it can unpause agents, which would undo the pause that you started with.